A software architect at a marketplace is sketching a shopping assistant on a whiteboard. His first draft has a component that sorts each message by type and sends it to one of several specialists. A colleague asks whether all those boxes are needed.

Anthropic's guide to commerce agents, dated September 2, 2026, describes a smaller core design: one model in a standard agent loop. In that loop the model reasons about a goal, explores context, takes actions through tools, learns procedures through skills, asks clarifying questions and observes the results until the goal is accomplished.

Two parts of his draft are absent from it. There is no intent router in front of the model segmenting the conversation, and there is no set of domain-specific agents behind it. Skills cover the long tail of features, and tools call the systems that the company already runs.